**Staying on the archived community Rust SDK**

A project built on the community-made `anthropic` Rust crate does not have to move just because that SDK has been archived. Anthropic's own release line, the Anthropic SDK for Rust, starts at 0.1.0 with an API unlike that of 0.0.x, so a team that wants to keep its existing code can continue with the older library. Doing so takes this dependency specification:

```toml
anthropic = "0.0.9"
```